Order matters when reaching media operations in the Zoom Video SDK for Web: the session has to be joined first, and the media object is fetched afterwards. The partner-built Zoom plugin for Claude warns about this in its reference, marking the call as one that belongs after `join`, never ahead of it. The object in question is the `Stream`, and the `VideoClient` method that returns it is `getMediaStream()`.

```
first:  join(topic, token, userName, password?, timeout?)
then:   getMediaStream() -> Stream
```